**Trust warning on the Zoho Books plugin listing**

The Claude marketplace listing for the Zoho Books plugin carries this warning: "Only use plugins from developers you trust. Anthropic does not control which tools developers make available and cannot verify that they will work as intended or that they won't change." It appears below the plugin's tool list, which includes tools such as `delete_contact`, `update_tax` and `create_sales_order` for automated billing and finance workflows.